Anthropic's Microsoft Entra application is the default sign-in for the Claude for M365 add-in, and it passes exactly eight per-user keys from extension attributes. The LLM gateway path gets `gateway_url` and `gateway_token`. Bedrock direct gets `aws_role_arn` and `aws_region`. Vertex AI direct gets `gcp_project_id`, `gcp_region`, `google_client_id`, and `google_client_secret`. Two of these, `gateway_token` and `google_client_secret`, are credentials, and they should not be written to extension attributes even though the application can pass them.